**Q: What does Zendesk consider the main security advantage of how it runs Claude?**

Abhinay Kathuria, Director of AI/ML at Zendesk, pointed to the hosting environment. In Anthropic's Zendesk case study he said: "Our most important security benefit is that Claude runs through the AWS environment we already operate and govern." AWS is Amazon Web Services, where Zendesk already runs its infrastructure. Zendesk serves Claude, the model behind the custom AI agents that its customers build, through Amazon Bedrock, and it keeps model processing in the AWS hosting regions it already uses.